Claude Models on Google Cloud comes in two offerings, Google managed and Anthropic managed, and Claude Opus 5.6 is available in each of them. Neither changes the model's identifier. The Google managed offering lists it as `claude-opus-5-6`, the Anthropic managed offering lists it as `claude-opus-5-6`, and the Claude API uses that same string. Users of a cloud platform should check the model-specific data retention requirements first.